**Linking a toolset to a server in `mcp_servers`**

An MCP toolset points at its server by name, and that name has to match one of the server names in the `mcp_servers` array. The length limit is 1-255 characters. For a Managed Agents agent on Amazon Bedrock, the Anthropic Terraform provider takes the value in `tools.mcp_toolset.mcp_server_name` on `anthropic_beta_bedrock_agent`. Here, a server called `tickets` needs to be present in `mcp_servers`:

```terraform
tools = [{ mcp_toolset = { mcp_server_name = "tickets" } }]
```